**Q: Is there a supported way to shed old reasoning from a long tutoring session on Claude Haiku 5.5? By turn forty the input is heavy.**

Yes, the feature is called thinking block clearing, and it removes older thinking blocks from a multi-turn conversation. Thinking blocks are the `thinking` content blocks that the model can produce ahead of its answer.

The buildup comes from a change between models. Claude Haiku 4.5 held on to the blocks of the latest turn only. Claude Haiku 5.5 keeps the blocks of every earlier assistant turn in context, and each one counts as input tokens. Hand-editing earlier turns carries a risk, because changing them invalidates thinking blocks on Claude Haiku 5.5.